An SDK that keeps leaving its users uninformed about Deprecated Model Context Protocol features puts its Tier 1 standing at risk. Surfacing those features, through native deprecation markers (required) and runtime warnings (recommended), counts toward conformance for the tier according to SEP-2596, created 2026-04-17 and Final. The consequence is tied to persistent failure. When a Tier 1 SDK shows that pattern, the procedure it becomes subject to is the Tier Relegation Process found in SEP-1730, the SEP behind the SDK Tiering System.